# Migrating a Managed Agents coordinator to `multiagent_20261001` (Python SDK)

In Claude Managed Agents (beta), the `multiagent` field lets a coordinator agent delegate to other agents. The older type, `{"type": "coordinator", "agents": [...]}`, can hand work only to the agents in its list and has no way to start workflow runs. A workflow run is the background execution of a program, written by the agent, that runs many agents in phases. To gain that ability, move the agent to `multiagent_20261001`.

1. Build the complete new block first. It goes out in a single `agents.update()` call.
2. Copy the old `agents` entries into `subagents.predefined_agents`. Their forms stay the same.
3. Move an advisor entry, if there is one, to `advisor: {"type": "enabled", "model": ...}`.
4. Disable `subagents.inline_agents`, so the agent stays limited to the listed agents as it was before.
5. If you enable workflows, disable `workflows.inline_agents` too and name the same agents in `workflows.predefined_agents`.
6. Put the `system` prompt line that says when to start a run in the same update.

For a coordinator that listed a reviewer and a test writer, the values to send are:

```python
system = ("You coordinate engineering work. For a change across many files, "
          "start a workflow run that reviews them in parallel.")

multiagent = {
    "type": "multiagent_20261001",
    "subagents": {
        "type": "enabled",
        "predefined_agents": [reviewer.id, test_writer.id],
        "inline_agents": {"type": "disabled"},
    },
    "workflows": {
        "type": "enabled",
        "predefined_agents": [reviewer.id, test_writer.id],
        "inline_agents": {"type": "disabled"},
    },
}
```

Sending everything together matters because a change of type replaces the whole block. A member that you omit falls back to its default, and inline agents default to on. Sessions that already exist continue with the old `coordinator` block.